The owner of a small legal-template marketplace asks her developer which savings on their Claude bill are safe and which will make the drafts worse. Claude Platform's cost levers divide along that line.

Free wins cut spend without lowering quality. They are prompt caching, token hygiene (trimming unneeded tokens), a prompt audit against the model being run, and batch processing, which is 50% off for work that can wait up to 24 hours.

Tradeoffs exchange cost for intelligence. They are model choice, effort, output caps and session budgets, an elapsed-time clock, and multimodel architectures.

The developer can start with the first group and treat anything in the second as a quality decision to measure on the marketplace's own drafts. A workspace spend limit is the backstop for both kinds of lever.